**Why does a user I removed keep coming back?**

*Removed someone from our Claude Enterprise member list. They logged in with SSO and reappeared. Why?*

A user you remove only in Claude is added again the next time they log in with SSO, so the removal also has to happen in your identity provider (IdP). What follows depends on how you provision users:

- **SCIM:** users you remove from your IdP app are removed from Claude Enterprise automatically.
- **JIT:** users you remove from your IdP app stay in the member list until an admin removes them.

With JIT, that means removing people in both places. If an Enterprise Admin Console organization shares your SCIM directory, check how removal from the IdP app affects it before you start.